# Design Note: Where a Password Goes in Claude's Saved Logins

Saved logins, a beta rolling out gradually on Pro, Max, and Ultra plans in the US, let Claude sign in to websites for a user. This note follows a password through storage and use.

**In storage.** Every saved password is encrypted both at rest and in transit. The cipher at rest is AES-256-GCM, and each login gets its own key, held by Anthropic. Usernames are encrypted as well, also with a key that Anthropic holds.

**At sign-in.** The password travels to the site's sign-in page and does not enter the chat. It is filled in only on the exact site for which it was saved. If Claude is working in the cloud browser, the password is entered in a browser that runs on Anthropic's servers. That is so for both permission modes: "Ask every time," where the user approves each sign-in with a passkey, and "Always allow," where Claude can sign in unprompted.

**What Claude sees.** Password fields are hidden from Claude, with one exception to keep in mind: a site that displays the password on the page may expose it to Claude. Once sign-in is complete, Claude can see and use what is on the site.

**What the user sees.** A saved password cannot be viewed or exported. The feature exists for sites the user wants Claude to work with, and it does not take the place of a password manager.

**Training.** Saved passwords are not used to train Anthropic's models.